**Q: When Claude lists my customers who've gone silent, I assume whoever has been away longest goes first?**

No. The review-reputation skill in Anthropic's Small Business plugin tells Claude to sort quiet customers by past value, not by length of silence. Its reasoning is that an owner has time for fifteen conversations, not two hundred, and those fifteen should be the relationships that mattered. The value measures, from most to least useful, are lifetime spend, order frequency, and most recent order size. Claude is to use whichever one the connected data actually supports and state which it used. One exception overrides the sorting: a customer who left a negative review and then stopped ordering is flagged at the top regardless of value.